A chief operating officer at a private credit firm has been asked to recommend reading before the partners discuss bringing AI into the business. One partner, wary of generic advice, asks two things: where do the recommendations come from, and what will we get out of reading them?

For Anthropic's guide "The AI investment firm", Anthropic says the guide draws from its own work with buy-side firms. From that experience it sets out two things: best practices for AI adoption, and the work Claude takes on for each team. The officer can tell the partner that the advice is Anthropic's account, grounded in its work with buy-side firms, and that it covers both how to adopt AI and what Claude does team by team. The guide is listed as a 49-minute read.